Claude Code may stop updating itself automatically once a developer signs in to their organization through the Enterprise Admin Console. The cause can be a setting whose name doesn't mention updates and that the admin may have saved only for Claude Desktop. Automatic updates are turned off whenever **Block nonessential telemetry**, on the console's **Telemetry & updates** page, is switched on.